An IT administrator has restricted company laptops so that Claude Code accepts only the firm's own organization, a restriction called the pin. Staff using an internal TypeScript Agent SDK tool now file identical "won't start" tickets, and she sorts them by hand.

The tool can sort them from `startup_failure_reason` on the result message (Agent SDK v0.3.274 or later), with `CLAUDE_CODE_STARTUP_FAILURE_RESULTS` set to `1` in the `env` option so every reason is reported.

- `org_pin_api_key_conflict`: managed settings require a first-party or Cloud gateway sign-in, but an API key, auth token, or `apiKeyHelper` is configured instead.
- `org_verify_failed`: the sign-in's organization couldn't be verified against the pin, for example because of a network failure or a revoked token.
- `org_pin_mismatch`: the sign-in belongs to an organization the pin doesn't allow.

Showing the value in the ticket tells her which case each person hit.